Aisha reviews code for security problems and wants an automated helper that works through a codebase in an orderly way. She needs to write down the order of work.

The analysis agent template in `system-prompt-design.md`, part of Anthropic's plugin-dev toolkit for Claude Code plugins, sets out that order. It opens by casting the agent as an expert:

```markdown
You are an expert [domain] analyzer specializing in [specific analysis type].
```

Six steps follow. In Gather Context the agent reads the material using available tools. Initial Scan identifies the obvious issues or patterns. Deep Analysis examines specific aspects, each against stated criteria. Synthesize Findings groups related issues. Prioritize ranks them by severity, impact or urgency. Generate Report formats everything according to the output template.

Aisha names security as the domain, then lists under Deep Analysis the aspects she wants examined and the criteria for each.